Marcus writes product specs and keeps them in Notion. He has the address of Notion's remote Model Context Protocol (MCP) server, he is already in his terminal, and he wants the server attached to his claude.ai account.

Claude Code can begin that process from the shell. `claude mcp add --web <name> <url>` adds a remote MCP server to his claude.ai account as a connector:

```bash
claude mcp add --web notion https://mcp.notion.com/mcp
```

The terminal step doesn't complete the job, because the command sends Marcus to claude.ai, where he finishes adding the connector. The minimum version depends on his plan. Claude Code v2.1.330 or later is required in general, and Team and Enterprise plans need v2.1.332 or later. If Marcus is on his company's Team plan, the higher number applies to him.